Sessions that keep appearing in a listing while their messages come back as 503 Service Unavailable can point to an unusable encryption key. On Claude Enterprise with customer-managed encryption keys (CMEK), transcripts of sessions from users' machines are encrypted with the organization's key, and only their metadata stays listed while the key can't be used. The 503 comes from the Compliance API's messages endpoint for local session transcripts.